**Do short-lived cloud credentials need manual renewal?**

A platform engineer supports subsidiaries that reach Claude from Office in three ways, and he is about to write a script reminding users to refresh expiring tokens. Claude for M365 renews all three kinds of credential automatically.

For an Amazon Bedrock sign-in, the add-in stores the user's Entra ID token and sign-in name, together with short-lived AWS credentials. For a Foundry sign-in through Microsoft Entra ID, it stores a short-lived Entra ID access token for the resource named by the Entra scope in the organization's manifest.

The third route is a Microsoft sign-in managed from the Enterprise Admin Console. It stores a short-lived token from Microsoft Entra ID for the organization's gateway or Foundry resource, and Microsoft's sign-in library keeps the tokens of that sign-in only in memory.